A data engineer has Claude Code hand parts of a pipeline audit to subagents. She worries that an overloaded model will kill one of them halfway through, and she wonders whether rescuing it would change the model that her own conversation uses.

A fallback model chain, an ordered list of backup models, covers this case, because Claude Code applies the chain to subagents too. She can save one in her settings:

```json
{
  "fallbackModel": ["claude-sonnet-5", "claude-haiku-5-5"]
}
```

When a subagent's request fails over, Claude Code tries the configured models in order. The subagent then continues on whichever model accepts the request. Her main session's model is unchanged, so the conversation she is typing in stays where it was. For a single session, `claude --fallback-model sonnet,haiku` sets a chain without editing settings, and the flag takes precedence over the setting.